**My MCP server is built. I assume I upload the code to the MCP Registry the way I would to npm, and can skip npm altogether?**

No, the MCP Registry doesn't hold your code. Package registries such as npm, PyPI, and Docker Hub are where packages with code and binaries are hosted. What the MCP Registry, currently in preview, hosts is metadata pointing to those packages.

Take a weather server as an example. The `weather-mcp` package would sit on npm, and the metadata in the MCP Registry would map the "weather v1.2.0" server to `npm:weather-mcp`. So if you distribute your server as a package, it still belongs on a package registry, and the MCP Registry entry tells people where to find it.